**task-manager-sample (Zoom Team Chat)**

task-manager-sample, found at github.com/zoom/task-manager-sample, is described by the Zoom plugin's Team Chat samples reference as a full-featured task management application with CRUD operations, meaning create, read, update and delete. Beyond those four operations on tasks, its key features are task assignment, due date tracking, status management and persistent storage. The reference, part of Anthropic's knowledge-work-plugins repository, recommends it for full application architecture.